Sibusiso is on call when every job that signs in to his company's Anthropic organization through one identity provider starts being turned away. He suspects that someone retired the provider's registration and wants to find out whether that happened and who did it.

The issuer is managed with the `anthropic_federation_issuer` resource of the Anthropic Terraform provider (public beta), which records an external OIDC identity provider trusted for the jwt-bearer grant. Two read-only string attributes answer his questions.

`archived_at` tells him whether the issuer is archived. If it is set, all rules that reference the issuer reject token exchange, which would explain failures across every job at once.

`archived_by_actor_id` tells him who did it. It holds the tagged ID of the actor that archived the issuer, with a `user_` or `svac_` prefix.